**A risk of Claude's file transfers: misleading file contents**

File transfers with connectors, a beta feature, let Claude save files that a connected app offers and open them. This carries a risk to account for before connecting anything: a file from an app can contain text written to mislead Claude. For that reason, connect only apps you trust.